**Decision guide: choosing a Bitrise MCP tool by task**

The Bitrise MCP Server, offered through the Bitrise MCP plugin in the Claude marketplace, covers a mobile app's path from setup to release. Users can register and configure apps, trigger and monitor builds, manage artifacts and caches, orchestrate pipelines, and ship releases to the App Store and Google Play. Its tools are named operations that an AI assistant can call. The questions below lead from a task to the listed tool whose name matches it.

**Does something need to be stopped?** For a build, the tool is `abort_build`. For a pipeline, it is `abort_pipeline`.

**Is the task about caches or webhooks?** Clearing cache items falls to `delete_all_cache_items`, and an outgoing webhook is set up with `create_outgoing_webhook`.

**Is an app being added or removed?** The listed tools are `create_connected_app` and `delete_app`.

**Are people being organized?** Two kinds of group appear in the tool names. Workspace groups are made with `create_workspace_group`, and `add_member_to_group` adds a member to a group. Tester groups have their own pair, `create_tester_group` and `add_testers_to_tester_group`.

**Does the task involve a CodePush deployment?** Seven tools apply, divided by action:

- To make one, use `codepush_create_deployment`.
- To look at one or at several, use `codepush_get_deployment` or `codepush_list_deployments`.
- To change one, use `codepush_update_deployment`.
- To promote or roll back, use `codepush_promote_deployment` or `codepush_rollback_deployment`.
- To remove one, use `codepush_delete_deployment`.